**Passing `false` to `openTelemetry` (Anthropic Java SDK)**

The `openTelemetry` method of `AnthropicOkHttpClient.builder()` takes either an `OpenTelemetryOptions` object or the value `false`. With `false`, OpenTelemetry tracing is off for the client being built. The setting belongs to that one client of the Anthropic Java SDK, and it can be combined with `fromEnv()` in the same builder chain.

```java
var quietClient = AnthropicOkHttpClient.builder().fromEnv().openTelemetry(false).build();
```